**I want my Claude Managed Agents agent to keep web search but stay away from a couple of content-farm sites. Is switching search off my only option?**

There is a finer control. The web tools of `agent_toolset_20260401`, `web_search` and `web_fetch`, can be restricted by site: `blocked_domains` suits your case of excluding a few sites, and `allowed_domains` suits a job whose sites are known in advance. These settings go on the web tool's entry in the toolset's `configs`. The on/off switch is separate: `enabled: true/false` works on any individual tool in the toolset, web or not. For example, this entry turns off the shell:

```json
{ "name": "bash", "enabled": false }
```

Use `enabled` to decide whether a tool is available, and the domain lists to decide which sites a web tool can reach.